L'Oreal, Lyft, and Rakuten are the three organizations whose examples and customer stories Anthropic chose to show enterprise AI transformation in practice. Their experiences support a guide for leaders that divides this transformation into three pillars. Anthropic introduced that guide, "Building AI agents for the enterprise," in an article dated April 30, 2026.